**How long a tag stays good**

Navigation of a tab, or a material change to its DOM, ends the validity of the element tags issued for it, and those tags never apply to other tabs. An application can also break them early without any warning by handing out new numbers for a tab that hasn't navigated. In the Claude API's browser use tool (`browser_toolset_20260801`), these tags are element references. Your own executor code creates them and records which underlying node each one stands for, using an accessibility-node ID, a stored selector or something equivalent.